**Q: I'm trying the Linear × Claude Managed Agents quickstart and can't find where to create the Linear OAuth app. I'm not an admin at my company, if that matters. Also, what goes in Developer URL?**

It does matter, because Linear OAuth apps are workspace-admin-only. Admins find them at `linear.app/<your-workspace>/settings/api`, which in the sidebar is Administration → API, then the OAuth Applications section. The quickstart's setup guide suggests that non-admins create a free personal workspace for testing. It says this takes two minutes and keeps an experimental agent out of production.

Developer URL is a required field, but it is cosmetic: it is only a link shown on the consent screen. Any real `https://` URL works.